**`protectedExclusion` and `entry` in srt on Windows**

`protectedExclusion` and `entry` are fields on items reported by the Windows (alpha) profile grant of Anthropic Sandbox Runtime (srt). A protected path readable through an access-list entry srt wrote appears among the `unprotected` items with `protectedExclusion: true`, and the `profile_exclusion_unprotected` warning names such paths first. Its `entry` is `explicit` when the entry is on the object itself, and `inherited` when it is a copy handed down from a directory above that could not be taken off the object. A `staleAllow` item has both fields too, with `protectedExclusion: false`.